**Q: Quick check: removing a Zoom Phone voicemail and changing its read status both come under the voicemail write scopes?**

That's right. Zoom's classic OAuth scopes `phone_voicemail:write` and `phone_voicemail:write:admin` are each associated with exactly two APIs, Delete a voicemail and Update Voicemail Read Status, as listed in the `classic-scopes.md` reference of the Zoom plugin in Anthropic's `knowledge-work-plugins` repository. The two scopes differ in whose voicemail they reach. `phone_voicemail:write` is described as "View and manage your call voicemail information", whereas `phone_voicemail:write:admin` is "View and manage all users' call voicemail information".